An aquarium's developer is scripting the cluster setup for a feeding-log agent so that a colleague can repeat it. The server part is done. What remains is the piece that runs the agent's shell and file tools, and the script must leave room for later configuration changes.

That piece of self-hosted Claude Managed Agents is the `cma-sandboxes` Helm chart, which runs the dispatcher and the sandbox pods in the namespace `cma`. Its settings live in `cma-values.yaml`. Before installing, copy the `release` line from `cma-server-values.yaml` into that file, with the version that tags your images:

```yaml
release: 1.2.3
```

Like the server chart, this chart refuses `helm upgrade` when the line is missing. The install command runs from the top directory of the extracted release archive:

```bash
helm install cma kubernetes/chart --namespace cma -f cma-values.yaml --wait
```